Repository admins are exempt from a classic GitHub branch protection rule unless "Do not allow bypassing the above settings" is ticked, and the token given to the Sentry autofix quickstart (anthropics/claude-quickstarts) usually belongs to an admin. A classic rule therefore fails the server's startup check. What passes is created under Settings > Rules > Rulesets > New branch ruleset: it targets the default branch, is Active, bypasses no one, and turns on "Require a pull request before merging" and "Block force pushes". Making the demo repository public is the workaround if the plan lacks rulesets for private repositories.